**Q: Once Claude has built my sheet, does every change have to go through Claude, or can I work in it myself?**

Both are possible in Claude Sheets, the beta spreadsheet inside Claude. You can ask Claude for changes, such as "Highlight anything that's overdue." To ask about a range, select the cells, right-click, and select "Ask Claude."

Direct editing works as well: type in cells and write formulas yourself, with over 250 functions available. You can also add comments on cells for your team. If a comment is meant for Claude, make sure "Send to Claude" is checked when you write it. Comments aren't available to people from outside your organization, and work that Claude does counts toward usage limits.